**Connector permissions in Claude Mobile (iOS and Android)**

Claude Mobile enforces Enterprise connector permissions, the custom-role rules that control tools on connected apps for members whose role is "Custom." Blocked tools are stripped from Claude's view, and any call to them is rejected. There is one display gap to know about: until interface updates ship, a blocked tool may still look active in mobile connector settings. It can't be used despite that appearance.